Outside the Claude 4 series, fine-grained tool streaming (Claude API tool input sent without buffering or validation) supports fourteen models, grouped here by family:

- Opus: `claude-opus-5`, `claude-opus-5-5`, `claude-opus-5-6`
- Sonnet: `claude-sonnet-5`, `claude-sonnet-5-5`, `claude-sonnet-5-6`
- Haiku: `claude-haiku-5-5`
- Fable: `claude-fable-5`, `claude-fable-5-1`, `claude-fable-5-2`
- Mythos: `claude-mythos-5`, `claude-mythos-5-1`, `claude-mythos-5-2`, `claude-mythos-preview`